**Schema and configuration hosts in the Claude Code default allowlist**

"Schema and configuration" is one category in the default allowed domains for Claude Code cloud sessions. It holds four hosts: json-schema.org, www.json-schema.org, json.schemastore.org, and www.schemastore.org. A session can reach them when its cloud environment uses **Limited** network access and the **Allow package managers** checkbox is checked, which is how a new environment starts out. An organization that has the unified HIPAA configuration applied should not go by this list, because the domains its sessions can reach are documented separately.